**Q: The counterparty moved off our standard wording, but what they proposed is one of our pre-approved fallback positions. I don't think that term needs to go to anyone senior under escalation-flagger. Am I reading it right?**

You are. The escalation-flagger skill in Anthropic's commercial-legal plugin (anthropics/claude-for-legal) tells Claude: "Don't escalate things that are actually fine." A term within the fallbacks documented in the practice profile, `~/.claude/plugins/config/claude-for-legal/commercial-legal/CLAUDE.md`, doesn't need to go up.

The contract as a whole can still escalate for other reasons. The skill checks for automatic triggers and for a contract value above the reviewer's threshold before it considers whether a term deviation is outside the fallbacks.